# How to write a streaming consumer that tolerates a model switch

A streamed Claude API response can change models partway through when the request uses server-side fallback (beta, header `server-side-fallback-2026-07-01`). A safety classifier refuses, and a model chosen through the `fallbacks` field takes over. These steps prepare client code for that event.

1. **Parse JSON from the last `text` block.** With structured outputs, the refused attempt may have emitted partial JSON before the `fallback` block, so joining all the text yields invalid data.

2. **Keep the format in place.** It carries over to the fallback model unless an entry removes it. On `server-side-fallback-2026-07-01`, a `null` `output_config` or `format` removes it. On `server-side-fallback-2026-06-01`, an entry's `output_config` lacking `format` does. A request with a schema might get no fallback, so include a path for refusals.

3. **Size buffers for several attempts.** `max_tokens` bounds one attempt's output, and the stream as a whole can be longer.

4. **Treat each attempt as a fresh start.** It consists of the original request plus its own entry and takes nothing from earlier attempts. Fields such as `messages`, `system`, `tools`, and `tool_choice` arrive unchanged, and the request's `service_tier` applies throughout.

5. **Avoid streaming through the tool runner.** The tool runner handles `fallbacks` in non-streaming mode, but its stream can fail after a fallback.

6. **Account for message threads.** Include `fallbacks` on all of a thread's requests or on none of them. The thread won't hold a turn that a fallback model wrote, even though the user watched it stream, and the API might skip a fallback model.